The brand-voice-enforcement skill of Tribe AI's Brand Voice plugin for Claude Cowork works from a model it calls "voice constant, tone flexes". Voice is the brand's personality and stays the same across all content, while tone adapts to the content type and audience. To apply voice, Claude is told to use the "We Are / We Are Not" attributes in the brand guidelines, incorporate approved terminology, reject prohibited terms, and follow the messaging framework and value propositions.